A nightly job at a travel company syncs the settings of its Claude span export. One evening it fails with status 409 at the moment Aisha, the on-call engineer, was editing the same settings from her terminal.

The failure comes from the Claude API's beta Update a Telemetry Destination endpoint, `POST /v1/organizations/telemetry_destinations/{destination_id}`. A telemetry destination is the organization's OpenTelemetry target: an OTLP/HTTP endpoint, its headers, its span contents and the workspaces it covers. When another request changes the destination while an update is running, the API returns a 409 `conflict_error`.

The remedy has two steps, in order. The job first reads the destination again, which shows what Aisha's request changed, and then retries the update. Aisha can build that into the job by treating `conflict_error` as the signal to re-read and retry.